**Readiness briefing: what must exist before the pipeline and maintenance plays**

Two plays in Anthropic's AI-native SDLC playbook (August 21, 2026) run Claude non-interactively, and the second builds on the first.

**CI/CD integration and deployment (Stage 5)** depends on Claude being in the PR review loop and on hooks serving as approval gates. Hooks are scripts that run before Claude acts and can allow, ask or block. The playbook's reason for this order is that gates must exist before automation accelerates anything through them. The infrastructure consists of:

- a CI platform with claude-code-action installed, or any runner able to call `claude -p`;
- model access through the API, or Bedrock, Foundry or Vertex where traffic must stay on the organization's cloud agreement;
- MCP servers for the deployment targets;
- a sandbox profile for agent jobs, without standing production credentials.

**Closing the loop (Stage 6)** invokes Claude when a watched metric breaches its control band. It requires intent.md, the structured output that restarts the loop, along with Claude-accelerated PR reviews, hooks as an action boundary and a CI/CD rollback path. It also needs read access to the repository, a metrics store the detection script can query (Prometheus, the CI system's API or equivalents), and somewhere for Claude to run stateless: a non-interactive step on a CI runner or an Agent SDK service in a sandboxed container. A scheduled GitHub or GitLab workflow, a monitoring webhook or a cron job inside the network supplies the trigger.

The detection script is fully deterministic, version controlled and unit tested. It tracks one metric with a stable rolling baseline, such as PR cycle time, typically using mean and standard deviation with Western Electric or similar rules to catch drift and spikes.

Rollback links the two plays. Stage 6 calls it on a breach, so it should be a single command, exercised regularly in staging and rehearsed more than any other path.